**Am I stuck resending old history forever?**

An async tool call was running at my first `compaction` block, so I kept every earlier message. This is threshold compaction on the Claude Messages API (beta, `compact_20260112` edit). My payload keeps growing. Is there an exit?

*Answer:* Yes, at a later `compaction` block that meets two conditions: it has a summary, and no call was running at it (no call's latest `tool_result` before it has `status: "running"`). You can then drop all the messages before that later block. The call finishing isn't enough by itself. Watch one side effect: dropping those messages also undoes any `tool_addition` or `tool_removal` block among them, so look for such blocks before you cut.